Nadia, a mobile developer, asked Claude in Slack to refactor a module on her company's own runner, then moved to another project. The changes were never pushed, and she assumes the branch will wait for her.

It may not. On the Enterprise plan, **Retention period for Claude Tag sessions** can delete inactive Claude Tag sessions. If a runner in a self-hosted environment still holds a session when the setting deletes it, the runner stops the session. As at the end of any session, it normally removes any local branch or working tree that it set up for that session alone.

Unpushed work can be lost at that point unless the runner's `post-session` hook saves it. Nadia should get the branch pushed, and ask whoever operates the runners to make the hook save unpushed work.